"Allow for all tasks" is an approval choice for the tools of a plugin's remote MCP server. Claude Desktop v6.28899.2 (2026-11-19) added it for third-party (3P) deployments, in Chat and in Cowork's Manually approve mode. The choice also covers unattended scheduled Cowork tasks, except when `mcpScheduledTaskApprovalLifetimeDays` is set. Administrators turn the choice off by setting `mcpPersistentAlwaysAllowEnabled` to `false`.